# When a Cowork session can run on a member's computer

Organizations on Claude Team or Enterprise plans may find that Cowork sessions are able to run locally on a member's machine as well as in the cloud. The message box tells you whether that applies. When it offers a choice between **Chat** and **Cowork**, both locations are possible, and the plan is using the legacy Cowork experience. Once chat and Cowork are combined, tasks begun in a conversation go to the cloud.